**Checking the thinking type before changing the model ID**

Changing only the model ID can break a request, because a thinking type the new model doesn't accept causes a 400 error. One known case is this setting, which every model with preserved thinking rejects, from Claude Fable 5.2 to Claude Sonnet 5.5:

```text
thinking: {"type": "enabled"}
```

Requests with `"disabled"` or `"between_tools"` need a per-model check of accepted types. To replace the rejected setting, leave `thinking` out or set its type to `"adaptive"`; either way you get adaptive thinking.